A babysitter's daughter turns seven next month, and she wants the afternoon off but must ask in English, which is her second language. Requests like this are what workers bring to Ask Aya, the National Domestic Workers Alliance's (NDWA) AI support tool built on Claude. Anthropic's case study lists concrete asks: how to request time off for a daughter's birthday, how to draft a raise request, or how to write a message to an employer in English when the worker's first language is Spanish. Ask Aya launched in March 2026. At the time of the case study it had about 2,200 users, with a larger rollout planned. NDWA's goal is to reach 10% of the 2.2 million domestic workers with the tool.